**Forty spent reminders in a long agent run**

After forty tool rounds, a transcript may hold many reminders that no longer apply, and a cleanup pass looks attractive. Removing them would save nothing, because an expired turn-scoped message is not rendered and adds no input tokens. It would also alter earlier history, and on Claude API models with preserved thinking (Claude Haiku 5.5, for example) later `thinking` blocks are verified against that history, expired entries included. These `role: "system"` messages with `"clear_at": "next_user_message"` (beta `mid-conversation-system-clear-at-2026-08-21`) must be replayed byte for byte.